The `zoom-meeting-sdk-android` skill, from the partner-built Zoom plugin for Claude in `anthropics/knowledge-work-plugins`, numbers its supporting files under a "Start Here" heading so they are read in a set order. After `android.md` come two concept files, a join/start example, high-level scenarios, three references and finally troubleshooting:

1. `android.md`
2. `concepts/lifecycle-workflow.md`
3. `concepts/architecture.md`
4. `examples/join-start-pattern.md`
5. `scenarios/high-level-scenarios.md`
6. `references/android-reference-map.md`
7. `references/environment-variables.md`
8. `references/versioning-and-compatibility.md`
9. `troubleshooting/common-issues.md`